**A plugin I installed in Claude Code comes with an MCP server, and the Errors tab says `Invalid MCP server config` followed by `Missing environment variables`. Where do those variables go?**

Set them in the shell you start Claude Code from, then start a new session. The full line in the `/plugin` **Errors** tab has the form `Invalid MCP server config for "<server>": <error>`, and the fix depends on the error after the server name. Here that error is `Missing environment variables: <names>`, where `<names>` lists the variables to set. Both steps are part of the fix: define the variables in the launching shell, and open a new Claude Code session afterward.